`ip-clause-review`, a skill in Anthropic's claude-for-legal `ip-legal` plugin, tells Claude to check an agreement for three AI-related terms: an AI-use disclosure obligation, a representation about the role of AI in the deliverables, and a mechanism to identify which portions are AI-assisted versus human-authored. If they are absent and AI-assisted creation is foreseeable (consulting, development, content creation, design), the rating is 🟠 High. The recommended fix is an AI-use representation plus a disclosure obligation, and the finding is tagged for verification against current Copyright Office guidance and case law.